**Q: Google-managed Claude models as the backend for self-hosted Claude Managed Agents. No `metadata.user_id` in my captured requests. Bug?**

That's expected. The server never adds `metadata.user_id`, the request-body field that holds the `cma-server` label by default, to calls bound for Claude Models on Google Cloud (Google managed). It also omits the field on calls to Amazon Bedrock and on calls to a model gateway that takes a request format other than the Claude API's.

You would see the field if your inference provider, the service that answers the server's model calls, were the Claude API or Microsoft Foundry, or if calls went to a gateway that accepts the same requests as the Claude API. Setting `inference.metadata.user_id` won't make it appear on Google Cloud calls, because that setting applies only where the field is already sent.